To spend less of a claude.ai usage limit on each task in Chat or Cowork, a user needs Claude to process fewer tokens, the small text units in which that limit is measured. Thinking, tool use, checking and revision all add to the count and to the wait. Turning down the effort setting reduces that work, and turning it up increases both the tokens spent and the response time.